**The `/status` command and shared limits in Claude Code**

The `/status` command in Claude Code shows the remaining usage allocation on a Pro, Max, or Ultra plan:

```
/status
```

That allocation is shared. On these individual plans, usage limits span both Claude and Claude Code, so all activity in either tool counts against the same limits. Warning messages also appear as the subscriber approaches any limit, which helps with monitoring usage.